**The path at the front of an async tool error message**

The path prefix in a Claude Messages API error points at the block or field that caused the rejection. Most async tool error messages begin with one, though not all do. Its numbers count from zero:

```text
messages.2.content.0: a `tool_result` can set `status: "running"`, or follow an earlier result of the same call, only when the call's tool is a custom tool that the request defines.
```

Here `messages.2` selects the third message and `content.0` selects that message's first block.